**My cleanup script expects an empty body after a DELETE. Is that what I get back when I remove a workspace member with the Claude API?**

No, a successful call returns HTTP 200 with a JSON object. The Claude API's Delete Workspace Member endpoint, `DELETE /v1/organizations/workspaces/{workspace_id}/members/{user_id}`, responds with three fields: `type`, `user_id` (a string) and `workspace_id` (a string). A response looks like this:

```json
{
  "type": "workspace_member_deleted",
  "user_id": "user_01WxYzAbCdEfGhJkMnPqRsTu",
  "workspace_id": "wrkspc_01AbCdEfGhJkLmNpQrStUvWx"
}
```

Your script can parse that body and log which user and which workspace the deletion applied to, since both IDs come back next to the object type.